Moving an application between clouds can change which Claude models are able to call its tools from code. The Messages API offers that ability on the Claude API, on Claude Platform on AWS, on Claude Models on Google Cloud (Anthropic managed), and on Microsoft Foundry (hosted on Anthropic), but each platform has its own model list. Claude Mythos 5.2, for instance, is listed on three of them and not on Claude Platform on AWS. The ability is named programmatic tool calling, and it runs in code execution containers.